**The `material` field in the self-hosted Agent Proxy's secrets file**

`material` tells Claude Code's self-hosted Agent Proxy where to read an entry's secret value. The secrets file is a YAML file on the proxy's machine, and each entry's `material` takes one of four forms: `file:<path>`, `env:<NAME>`, `aws-secretsmanager:<arn-or-name>` on AWS, or `gcp-secretmanager:projects/<project>/secrets/<secret>/versions/<version>` on Google Cloud. Don't write `inline:`, since that form places the secret value in the secrets file itself.

```yaml
example-api-token:
  material: file:/etc/agent-proxy/secrets/example-api-token
  allowed_hosts: [api.example.com]
```